Size and timeout settings on the load balancer or ingress for the `cma-server` Service must fit the traffic of self-hosted Claude Managed Agents on Kubernetes. Allow request bodies up to 32 MiB, and set higher limits for uploads if you use the Files API. Make the default read timeout 2 minutes. Git requests get a separate read timeout of 10 minutes, applied to paths that match this pattern:

```
^/cma-[a-z]+/git/
```